**We're upgrading our file-editing agent off Claude 4. Will I lose the text editor tool on the newer models?**

Not on any of these. The text editor tool (`str_replace_based_edit_tool`), which lets Claude view and modify files through the Messages API, is supported on:

- **Opus:** `claude-opus-5`, `claude-opus-5-5`, `claude-opus-5-6`
- **Sonnet:** `claude-sonnet-5`, `claude-sonnet-5-5`, `claude-sonnet-5-6`
- **Haiku:** `claude-haiku-5-5`
- **Fable:** `claude-fable-5`, `claude-fable-5-1`, `claude-fable-5-2`
- **Mythos:** `claude-mythos-5`, `claude-mythos-5-1`, `claude-mythos-5-2`, `claude-mythos-preview`

That makes fourteen model IDs. Several Claude 4-series models, including `claude-opus-4-8` and `claude-sonnet-4-6`, are supported as well, so the tool is available on those during a gradual migration.